**Finding out that an imitating marketplace name broke your plugins**

When a registered Claude Code marketplace has a name that imitates one of Anthropic's official marketplaces, versions before v2.1.282 listed its plugins as failed to load, with no mention of the name as the reason. Later versions identify the cause in two places. The marketplace's own error says `Claude Code refuses this marketplace's name: it looks like one of Anthropic's own`. Each affected plugin, in `claude plugin list` and the `/plugin` **Errors** tab, carries a message opening with text such as `Claude Code refuses the marketplace name "anthropic-plugins-v2"`.